**Vendor prefix of an MCP extension identifier**

The vendor prefix is the first part of a Model Context Protocol (MCP) extension identifier, which has the form `{vendor-prefix}/{extension-name}`. According to SEP-2133 (created 2025-01-21), the prefix SHOULD be a reversed domain name that the extension's author owns or controls, much like Java package naming. Its purpose is to prevent identifier collisions. A company that owns `example.com` would use:

```
com.example/
```

SEP-2133 is Final and historical; current requirements are in the MCP specification.